A stream parser for the Claude Messages API cannot assume that every content block gets incremental updates, because some blocks are delivered complete with zero `content_block_delta` events. One such case is the block at each model boundary of a server-side fallback, named `fallback`. Server tool results behave the same way, `web_search_tool_result` being one example. So do `redacted_thinking` blocks, except when token estimates have been requested.